A 90 percent exploitability rate is what one security team reported for model-generated vulnerability findings, on the condition that the threat model was well-defined. The same team saw its best results on systems with thorough documentation: threat models, system design docs, requirements and constraints. The figure is that single team's observation, quoted by Anthropic in its guide to working with Claude Opus, "Using LLMs to secure source code" (May 27, 2026).